Per-request billing records are the basis of the WideSearch cost-concentration chart in Anthropic's Claude Platform guide "Optimizing for cost and intelligence." WideSearch is a benchmark of broad web-research tasks, and the chart shows 59 of the 60 runs performed. The remaining run had no cost recorded with its result and was excluded. It was billed $10.91 USD out of a total of $432.31 USD.